At a language school, the conversation-practice assistant gets changed in two ways. Teachers adjust it by hand through a small web form, and a scheduled script sometimes overwrites it. The developer wonders whether he needs his own locking table so that the form is careful while the script just writes.

The update call in Claude Managed Agents already covers both cases. On `POST /v1/agents/{id}`, the `version` field is optional. Supplying it gives optimistic concurrency: the update is accepted only if the number matches the agent's current version, and a mismatch returns a 409.

```
POST /v1/agents/{id}

{"version": 7, "description": "Spanish conversation practice"}
```

Omitting `version` applies the update unconditionally:

```
POST /v1/agents/{id}

{"description": "Spanish conversation practice"}
```

The first form suits the teachers' form and is the recommended default. With the second, the most recent update silently replaces any concurrent one.